Claude's API is stateless, so a request does not carry over the earlier turns of a conversation. A reference answer in the evaluation set of the Claude Cookbook guide "Retrieval augmented generation" (published July 2, 2024) gives the consequence for multi-turn applications: the complete message history has to be sent with every request. In practice, the application keeps a conversation history array, appends each new message to it, and includes the whole array in each later API call.